**Applying a flat discount or markup to Claude Code cost figures**

An administrator who wants every dollar figure in Claude Code moved by the same factor needs only one number. Choose something under 1 to lower the figures, or over 1 to raise them, staying above 0 and no higher than 10. The factor reaches all models, whether or not they have per-model rates. That number is `multiplier`, one of the two fields of the `modelPricing` key; the other, `overrides`, holds per-model rates. The key works only in managed settings from v2.1.242, and raising figures requires v2.1.271.

```json
{
  "modelPricing": {
    "multiplier": 1.2
  }
}
```